**Must the app's own model analyze its failures?**

No. Take a team whose Claude app is evaluated on the model it ships with, and whose eval transcripts need careful reading each round before a fix is proposed. That reading can go to a different model, and a stronger one is often worth using, while the scored runs stay on the app's model. Unless the user objects, the pick is open. This separation between the diagnosing model and the model under test is part of `/claude-api hillclimb`, the workflow for iterating against a fixed eval.